Fewer slots per record and reuse of freed slots are the two routes to a lower storage cost that one Claude marketplace listing promises for Solidity contracts. A slot here is a 256-bit unit of contract storage. The listing's wording is "fewer slots per record, and freed slots reused," and the tool it credits with this is Solidity Storage Optimizer, which comes with the Solidity Workbench plugin.